**Adding, changing or removing metadata keys on a Claude API work item**

Deleting a metadata key from an environment work item takes a null value for that key, and adding or overwriting one takes a string value, which upserts it. If the `metadata` field is omitted altogether, the metadata already on the item is preserved. These merge rules apply to the `metadata` patch of the `BetaSelfHostedWorkUpdateRequest` object. The operation that updates metadata this way is `POST /v1/environments/{environment_id}/work/{work_id}`, named Update Work Item in the Claude API's beta Environments reference.